Anthropic's Education Report "How people check Claude's work," published on Claude Academy, collects accounts from 129 Claude Academy participants about how they vetted the quality and accuracy of recent work done with Claude. The interviews were run with the help of Anthropic Interviewer. Most respondents had used Claude daily for six months or longer, well above typical use in the general population. That makes the report a good catalog of experienced users' checking habits, but Anthropic makes no claims about how common those habits are beyond the 129 people interviewed.